A startup's only engineer is unsure how to organize one web address that must deal with installs, commands, clicks and removals from a Zoom chat bot. The basic handler in the Zoom plugin's Team Chat webhook guide, from a partner-built Claude plugin, uses a single `app.post('/webhook', ...)` route with three steps. It first calls `verifyZoomWebhookSignature(req)`, which checks Zoom's signature on the request. It then reads `event` and `payload` from `req.body`, and finally switches on the event:

```javascript
const { event, payload } = req.body;

switch (event) {
  case 'endpoint.url_validation':
    return handleUrlValidation(req, res);
  case 'bot_installed':
    return handleBotInstalled(payload, res);
  case 'bot_notification':
    return handleBotNotification(payload, res);
  case 'interactive_message_actions':
    return handleButtonClick(payload, res);
  case 'app_deauthorized':
    return handleBotUninstalled(payload, res);
}
```

The five cases cover URL validation, installation, messages and slash commands, button clicks and removal. The full handler also has a `default` case for any other event.